# Onboarding letter: the responses our Claude agent never builds on

Welcome to the agent team. Our loop runs on Claude API message threads, a beta feature (header `message-threads-2026-08-12`) in which the server holds the conversation and each continue request sends only the latest messages. Before you touch the loop, learn the responses after which we open a new thread with a create request.

The first is `stop_reason: "refusal"`. The API might already hold the refused turn, and a continue request has no way to remove it. We create a new thread that omits or rephrases the turn that caused the refusal. One exception applies: if the refused response contains a `compaction` block, the summary was what got refused, the API stored nothing, and this rule is not the one to follow.

The second is output that doesn't match our schema. It happens rarely. On models later than Claude 5.5, you may see the response stop with `schema_enforcement_failed`, or an `error` event when a stream has already delivered part of a strict tool call. Whether or not the API stored the response, we execute none of its tool calls and we don't continue from it.

The third is a stream that drops while a strict tool or a JSON output format is in use. We treat it exactly like a schema mismatch. In both cases, the new create request leaves the response out and ends with our last message.

Our services that use the SDK thread helper get the refusal case handled for them: the helper doesn't keep the refused turn, and its next turn begins a new thread. It can, however, keep a mismatched response. Check whether its params end with that `assistant` message, and take the message out of `messages` before you create the new thread.